**Which Claude Desktop version do the artifact app MDM keys need?**

*My plan is to deploy the device policy keys for artifact apps today and update Claude Desktop next month. Old versions just skip keys they don't recognize, don't they?*

Reverse the order. On Windows, an older Claude Desktop version that doesn't know these keys can turn off computer use, so update the app before you add them.

The device policy (MDM) keys that turn off installed artifact apps (beta), app permissions, or full access need Claude Desktop 6.6395.1 or later on macOS and 6.6395.0 or later on Windows. The two platforms have different minimums, so check each part of your fleet against the right number and deploy the keys after that.